**Detecting a hidden band from a Claude Code mod**

Once a terminal user collapses the band above the Claude Code prompt, whatever a mod drew there is hidden, and the mod may need to present it in another place until the band returns. This is possible because collapsing doesn't stop the mod's `ui.render` hook, the JavaScript function that returns what to draw. The hook checks `e.props.isCollapsed` on the event it receives, a prop available from Claude Code v2.1.321 onward.